**Q: I installed the claude-for-msft-365-install plugin a few months back when we first rolled out the Office add-in over Bedrock. I'm about to deploy again. It's a one-time install, so I can just rerun the wizard, right?**

A: Check the version first. The plugin should be kept current before each deployment of the Claude for M365 add-in, not only the first one. List your installed plugins:

```bash
claude plugin list
```

Compare the version shown there with the latest published version in the `anthropics/financial-services` repository on GitHub. If yours is older, update it:

```bash
claude plugin update claude-for-msft-365-install@claude-for-financial-services
```

After that, run `/claude-for-msft-365-install:setup` from inside Claude to start the setup wizard.